**Two IDs to have in hand before a Ruby session starts**

Nothing can run in Claude Managed Agents until an agent exists, so Ruby code that provisions its own resources begins by making one. It also prepares an environment, which the session call names by ID. The Ruby SDK methods for these jobs are `client.beta.agents.create` and `client.beta.environments.create`. Only once both objects exist does `client.beta.sessions.create` have something to point at. In production the agent create call belongs in setup, and the request path reuses the stored ID.

```ruby
client.beta.sessions.create(
  agent: agent.id,                # from client.beta.agents.create
  environment_id: environment.id  # from client.beta.environments.create
)
```